**How do I detect, through the Compliance API, that a user deleted a chat in claude.ai?**

Check the `deleted_at` field, not the status code. A chat that a user deleted in claude.ai does not return 404. The Compliance API still lists it and still returns it, with `deleted_at` populated and the message content removed.

Attached files behave differently. They are usually deleted with the chat, although exceptions exist, and a request for a deleted file returns 404. Files removed this way get no `claude_file_deleted` activity in the Activity Feed. When you reconcile them, search for the chat's `claude_chat_deleted` activity, because a per-file delete event will not be there.